An e-commerce analytics agent on Claude Opus 4.6 runs several database queries per question. Its requests give the model a fixed token allowance for reasoning, and the developer notices that no fresh reasoning shows up between one query result and the next call.

The cause is the thinking mode. Claude Opus 4.6 (`claude-opus-4-6`) offers two in the Claude API: adaptive thinking, where Claude determines when and how much to think, and legacy manual extended thinking, set with `type: "enabled"` and `budget_tokens`. Interleaved thinking, meaning thinking between tool calls, comes only from the adaptive mode on this model. The manual mode does not interleave on Claude Opus 4.6.

She replaces the budgeted setting with the following request parameter:

```json
"thinking": {"type": "adaptive"}
```

Interleaving is then automatic. Thinking depth in this mode is steered with effort, for example `output_config: {"effort": "medium"}`, not with a token budget.